**How many lessons are in the opening part of "Claude Code in action"?**

*Quick one. First section of the Claude Academy course on Claude Code: how many lessons, and what are they called?*

Just one. The first section of Claude Academy's "Claude Code in action" course is titled "Steer the work", and its single lesson is "Steering long sessions". That makes it the smallest of the course's four teaching sections by lesson count. Once "Steering long sessions" is done, the course outline moves on to the next section, "Configure Claude".